A script that pipes Claude's answers to another program should keep refused and truncated replies off standard output. The Claude API's beta Rust SDK (the `anthropic` crate) makes this a three-arm `match`: one arm for a refusal, one for a reply that hit `max_tokens`, and a wildcard for the rest. The value being matched is `message.stop_reason`.

```rust
use anthropic::types::messages::StopReason;

let message = client.messages().create(params).await?;
match message.stop_reason {
    Some(StopReason::Refusal) => eprintln!("Refused: {:?}", message.stop_details),
    Some(StopReason::MaxTokens) => eprintln!("Cut off: raise max_tokens"),
    _ => println!("{}", message.text()),
}
```